**When is per-round approval worth it in a hillclimb loop?**

*We're tuning a Claude-powered app against our eval, and part of what the loop would rewrite is copy that our customers read word for word. My instinct is to let it run and look at the scores later. Is that fine?*

For that artifact, per-round diff approval is the recommended choice. In the `/claude-api hillclimb` loop, this means each round's diff is shown to you for a yes/no before the round runs, instead of being applied automatically and reviewed afterward. The recommendation covers customer-facing copy, legal, medical or regulated content, and anything you have said a human must own. Your choice is recorded as `approve_each_round` in `_state.json`, the file holding the loop's state.